**Why `disableAllHooks` leaves the AGENTS.md plugin on**

Settings hooks and installed plugins are what `--bare`, `disableAllHooks` and `allowManagedHooksOnly` control in Claude Code. Built-in plugins are not covered, so none of these switches off the built-in plugin that handles `AGENTS.md`, and no other hooks setting or CLI mode does either. To have the engine read only `CLAUDE.md`, a person opens `/plugin`, finds agents-md among the built-ins and disables it.